A directory administrator at a nonprofit receives a request from the web team: their GitHub security scan has to sign in to Azure. He wants to know what identity to create and which values to hand back.

The Claude Security plugin's GitHub Action on Microsoft Foundry signs in through a Microsoft Entra application made for that job alone. If he uses the CLI, he also creates its service principal with `az ad sp create`. He adds one federated credential for each full OIDC subject: `<subject>:pull_request`, and `<subject>:ref:refs/heads/<branch>` for each branch of a scheduled or manual scan. The `<subject>` prefix is printed by:

```bash
gh api repos/OWNER/REPO/actions/oidc/customization/sub --jq .sub_claim_prefix
```

Each credential uses the issuer `https://token.actions.githubusercontent.com` and the audience `api://AzureADTokenExchange`. The application's IDs are then saved as the variables `AZURE_CLIENT_ID` and `AZURE_TENANT_ID`.